**Cold run or follow-up: one value decides**

The first review of a repository starts cold with a cap of 0.25 USD (`FIRST_RUN_BUDGET_USD`), and later reviews continue the earlier session with a cap of 0.20 USD (`FOLLOW_UP_BUDGET_USD`). In the Claude Cookbook's scheduled repository reviewer, written with the Claude Agent SDK for Python, a single argument tells the two cases apart. `None` means a cold run, while a saved session id means a follow-up. Because the run halts once the budget is already exceeded, actual spend may land above either figure. The argument is `resume_session_id`, and it feeds two `ClaudeAgentOptions` fields:

```python
resume=resume_session_id,
max_budget_usd=FOLLOW_UP_BUDGET_USD if resume_session_id else FIRST_RUN_BUDGET_USD,
```